**Accepted risk attestations on automatic controls**

An Accepted risk (`accepted_risk`) attestation on an automatic control affects the Claude Compliance API security posture response differently depending on the check. When the check fails and the attestation is in effect, `status` is `failed_check_accepted_risk`, `rating` is `passed`, and the `attestation` object is shown. When the check passes on the accepted value, `attestation` is `null`, the `status` is the one that the automatic check gives, and the `rating` is again `passed`.